Tinydot is a plugin listed in the Claude marketplace for people who keep tinydot sites. With it, a user can write, edit, review and customize those sites through Claude. There are two routes to a site: the tinydot folder on the user's Mac, or the tinydot connector, which works anywhere.